A Kubernetes Deployment is the resource used to run the Claude apps gateway on a cluster, the same as for any other stateless service. The gateway reads its `gateway.yaml` configuration from a mounted ConfigMap, while sensitive values are mounted from a Secret. Inside the YAML, a secret is referenced either by file path or as an environment variable. The file form looks like this:

```
${file:/path/to/secret}
```

For credentials, the platform's workload identity is preferred over static keys.